**Q: My SDK app injects messages while Claude is mid-turn, and some are relayed text that the user never typed. How does Claude Code treat them with telemetry off?**

Claude Code 2.1.332 changed mid-turn messages from the SDK and from `claude -p` to count as the user's where feature flags aren't fetched. That condition holds on clouds or with telemetry off, for example, and the change applies from Opus 4.8 on. An app that passes along text from somewhere other than the user should mark that relayed text with this field:

```
isSynthetic: true
```